**Our dashboard has a page per Slack channel, and I want a "Bundles here" panel on it. How should I fetch that from the Claude Tag API?**

You have to build it from the Bundle side. The Claude Tag API (beta, Claude Enterprise organizations only) has no endpoint that lists the Bundles of one channel or workspace. A Bundle is a named set of access such as connectors and repositories, and its targets are its attachments.

Call List Bundles, list each Bundle's targets, and match the targets back to channels. An `slch_` ID points to one channel, and an `slws_` ID points to a workspace and its channels. The panel won't be complete: the API leaves out Bundles that Claude Tag manages, and targets show only channels and workspaces, so check claude.ai for other attachments.